**The 400 error tied to preserved thinking in Claude prompt caching**

A 400 error is a possible response from the Claude Messages API when three conditions meet: the model is one with preserved thinking, the request edits earlier content, and the request sends thinking blocks back. Prompt caching setups with several `cache_control` breakpoints make it tempting to rewrite one segment, such as the reference documents in the system prompt, while a chat is under way. On these models, the change belongs in a new message during the conversation, with the earlier content left as it was.